Round 1 of `prompts/03-stress-test.md`, the stress-test prompt in Anthropic's Claude Code Migration Kit, ends at the amendment queue. The agents never edit the rulebook; they queue each proposed rule change with its evidence. Claude shows the human that queue and the adherence findings, not the translations, then deletes Translator A's worktree and Translator B's scratch directory, confirms the deletions in the report, and exits. The human applies amendments at the gate, and no fan-out starts until the human signs off.